**Small Python project, single file, Claude Managed Agents. Do I really need a separate setup script?**

A separate script is one option, and a guard is the other. The rule in Managed Agents (beta) concerns the runtime path: each run should only load a stored agent ID and call `sessions.create()`. The `agents.create()` call belongs either in a setup script or inside a guarded block:

```python
if agent_id is None:
    ...  # call agents.create() here and persist the returned ID
```

The guard only helps if the ID survives between runs, so save it to a config file, an environment variable or a secrets manager, and load it into `agent_id` at startup. An unguarded `agents.create()` at the top of the hot path accumulates orphaned agents and adds create latency to every run.